**`anthropic.BetaModelListParams` (Go) and the matching TypeScript change**

`anthropic.BetaModelListParams` is the struct that `client.Beta.Models.List` takes in the Claude Go SDK, and it carries the `Betas` field. On API version `2026-10-21` the non-beta `ModelGetParams` and `ModelListParams` no longer have that field.

```go
page, err := client.Beta.Models.List(ctx, anthropic.BetaModelListParams{
	Betas: []anthropic.AnthropicBeta{beta},
})
```

TypeScript changes the same way: `betas` is no longer a property of `Anthropic.ModelRetrieveParams` or `Anthropic.ModelListParams`, so beta headers are sent like this:

```typescript
const page = await client.beta.models.list({ betas: [beta] });
```